**Q: We check signatures on our models and binaries when we deploy them. That covers tampering, right?**

A: A check at deployment alone leaves a gap. Anthropic's "Zero Trust for AI Agents" guide warns that signatures verified only at deployment might not catch subsequent tampering.

The guide makes two recommendations. Cryptographically sign models and software at every stage through production deployment, and verify integrity at runtime, because runtime verification confirms ongoing integrity. Both belong to the guide's phase on managing supply chain risks, which holds that threats can be introduced at any time when components can be tampered with between source and consumer.